**I have one afternoon to harden an agent that runs shell commands for Claude. Where does that time buy real protection?**

Spend it on isolation. The Claude API's bash tool (`bash_20250124`) is a client tool, meaning that Claude only names a command and your application runs it in a shell that you own. The control that actually contains those commands is running the entire bash session inside a container or a virtual machine. A validation function that inspects each command string before it runs is still worth adding, but treat it as a tripwire for obvious mistakes. It is not an enforcement boundary. Anthropic's Python example validator shows why: it misses the pipe in `cat data.txt|grep x`, because its tokenizer keeps `data.txt|grep` together as one token.